An operations lead has three different secrets to hand an agent: a plain token for Linear, an expiring login for another tool server, and a Notion API key. He asks how each should be described.

The CMA API reference in Anthropic's launch-your-agent skill shows three `auth` types for credentials in a Claude Managed Agents vault, the store for an agent's secrets. Use `static_bearer` for an MCP server's token, `mcp_oauth` for an MCP server's OAuth access token with its expiry and refresh details, and `environment_variable` for a named secret with a `networking` setting.

```
{"display_name":"Linear key","auth":{"type":"static_bearer","mcp_server_url":"https://mcp.linear.app/mcp","token":"..."}}
{"auth":{"type":"mcp_oauth","mcp_server_url":"...","access_token":"...","expires_at":"...","refresh":{...}}}
{"auth":{"type":"environment_variable","secret_name":"NOTION_API_KEY","secret_value":"...",
 "networking":{"type":"limited","allowed_hosts":["api.notion.com"]}}}
```

In the Notion example, `limited` networking lists `api.notion.com` as the allowed host. Each body is posted to `/v1/vaults/$VAULT_ID/credentials`.